**Q: I was about to write a paragraph of system prompt telling Claude Sonnet 5.6 to reason less. A teammate says I'm starting in the wrong place. Am I?**

Your teammate is right about the order. On Claude Sonnet 5.6, try `low` effort first. The `effort` parameter in the Claude API guides thinking depth, and a lower setting reduces overall thinking and token usage.

If Claude Sonnet 5.6 still thinks more than you want at `low`, move on to prompting, and add the prompt that Anthropic tested on that model, which is part of its prompting guidance for Claude Sonnet 5.6. Keep in mind that effort doesn't guarantee a token count. A hard ceiling comes from `max_tokens`, which caps thinking and response text combined.